Designing database tables for stored Claude conversations, Daniel gives each message a single text column. His importer breaks on the first message where the assistant called a tool.

The response from Get chat messages in the Claude Compliance API, `GET /v1/compliance/apps/chats/{claude_chat_id}/messages`, has more structure than that. At the top level it contains the chat's `id` and a `chat_messages` array. Each message in the array includes:

- `id`, such as `claude_chat_msg_abcd1234`
- `created_at`, a date-time
- `artifacts`, versioned documents the assistant generated or updated, or null
- `files`, binary attachments the user uploaded, or null
- `content`, an array of blocks

A block's `type` is `text`, `tool_use` (a tool invocation the assistant requested) or `tool_result` (what the tool returned). Daniel's importer should loop over `content` and branch on `type`.